# Porting note: moving an Access Transparency reader to Claude Platform on AWS

A tool that reads `anthropic_access` events (Access Transparency's records of Anthropic personnel viewing your data) from the Compliance API Activity Feed needs several changes when it moves from Claude Platform to Claude Platform on AWS.

**What stays.** The Compliance API must be on before any event can be read.

**Authentication changes.** On Claude Platform, the tool holds a Compliance Access Key or an Admin API key that can read the Activity Feed. On Claude Platform on AWS, drop the key and sign each request with AWS credentials. Grant the tool's IAM principal `aws-external-anthropic:ListComplianceActivities`.

**The request target.** Send a signed HTTPS `GET` made of these parts:

| Part | Value |
| --- | --- |
| Host | `aws-external-anthropic.{region}.api.aws` |
| Path | `/v1/compliance/activities` |
| Header | `anthropic-version: 2023-06-01` |
| Optional query string | `activity_types%5B%5D=anthropic_access` |

For `{region}`, use the region of one of your workspaces. The filter returns Access Transparency events only. Make sure the brackets go out encoded, because the signature won't match otherwise.

**Enabling is a separate permission.** Turning on the Compliance API takes `aws-external-anthropic:UpdateComplianceSettings` on `Resource: "*"`, an action that the `AnthropicFullAccess` policy includes.

**Assumptions about triggers.** With Enterprise Frontier Safeguards (EFS) or Enterprise Data Controls (in beta on Claude Platform), a workspace on Claude Platform gets Access Transparency when you turn on EFS, attach a customer-managed key, or turn off Anthropic Human Review. Claude Models on Google Cloud (Anthropic managed) has the same three triggers. Claude Platform on AWS lists two: turning on EFS for the workspace and attaching a customer-managed key to it. Update any logic that predicts which workspaces produce events.